A support user who wants to see a bulk maintenance change before applying it, prepare a reply or an internal note for approval, or make a controlled update to a ticket can do each of these for Zendesk Support inside Claude. All three are capabilities of the Zendesk MCP Bridge plugin, which is available to those enrolled in the Zendesk Bridge Open EAP.